Dev is starting a Zoom app that will place podcast guests on a custom canvas. Before writing any drawing code, he wants to know what the app has to declare when it starts up.

An app built on the Zoom Apps SDK Layers API, which draws immersive layouts and camera overlays, lists its required capabilities in `zoomSdk.config`. The Zoom plugin's Layers API reference gives fourteen of them, with `version: '0.16'`:

```javascript
await zoomSdk.config({
  capabilities: [
    'getRunningContext',
    'runRenderingContext', 'closeRenderingContext',
    'drawParticipant', 'clearParticipant',
    'drawImage', 'clearImage',
    'drawWebView', 'clearWebView',
    'postMessage', 'onMessage',
    'sendAppInvitationToAllParticipants',
    'onMyMediaChange',
    'onRenderedAppOpened'
  ],
  version: '0.16'
});
```

The list includes the calls that open and close a rendering context and a draw and clear pair each for participants, images and the webview. It also has `postMessage`, `onMessage`, the invitation call that a host uses to transition other participants, `onMyMediaChange` and `onRenderedAppOpened`.